Existing sessions of a Claude Managed Agents agent keep the tools they started with, even after an administrator changes the agent's tools in response to a risk detection flag. Editing the agent is therefore only part of the repair. The existing sessions need attention too, as do any coordinators and clients that pin the agent's old version.